Users of Wen's onboarding command complain that it jumps between topics, asks things that earlier answers made irrelevant, and never says how much is left.

Each complaint matches a point in the flow guidance of the command-development skill, part of Anthropic's plugin-dev plugin. For an interactive Claude Code slash command, meaning one that asks the user questions as it runs, the skill recommends:

- **Logical order**, so that questions flow naturally.
- **Building on previous answers** in later questions.
- **Minimizing questions** by asking only what is needed.
- **Grouping related questions** together.
- **Showing progress**, so users know where they are in the flow.

The skill's multi-agent-swarm example illustrates the second point: its dependency question lists the agents that the user defined earlier. For grouping, the AskUserQuestion tool accepts 1-4 questions per call. Wen can reorder her prompts, drop the unneeded ones and mark each stage.